An account manager named Lena has a client who needs to reach the place where verification happens, and she asks her engineering team for a link that she can pass along to that particular client.

The team can generate one with Create Enrollment URL, part of the beta User Profiles API. The client is already registered as a user profile, the record that represents one end customer of a platform, so the call takes that profile's ID in its path:

```
POST /v1/user_profiles/{user_profile_id}/enrollment_url
```

The endpoint creates a link that sends the profile's end customer to the Verification Portal from Claude Platform on AWS. Because the link is created for a specific profile, the engineers fill in `{user_profile_id}` with the ID of Lena's client, make the request, and hand her the resulting link to forward.